**Q: What gets recorded for each item in the Early Reachability Audit's inventory?**

The checklist for this stage of the Claude Security plugin's attack-surface-analysis skill asks for four records per item: the boundaries it is early against (the ones it can be reached before, such as authentication), the configuration required or none, its sensitivity properties, and its complexity numbers. Each item also gets an intent class backed by recorded evidence. Intended-early means the code's function requires running before the boundary. Unintended-early means nothing about its function requires that, and the reachability comes from dispatch structure, a missing or late guard, or an ordering accident. Unknown is for ambiguous evidence, and unknowns are queued for the user.